About one to three seconds can pass between a Claude Managed Agents session reporting that it is idle and its output files becoming visible. This short delay is an indexing lag. It starts from the `session.status_idle` event and affects `files.list`, which is `client.beta.files.list` in the Python SDK's beta namespace. One or two retries are the recommended response to an empty result.

```python
import time

def list_files():
    return client.beta.files.list(
        scope_id=session.id, betas=["managed-agents-2026-04-01"]
    ).data

entries = list_files()
if not entries:
    time.sleep(3)
    entries = list_files()
```